Safety cannot be negotiated away in healthcare, in the view of one company founder quoted on claude.com/solutions/healthcare. He went on to credit Anthropic as having been a clear leader in building models whose safety foundations are strong. The remark belongs to Justin Norden, MD, who co-founded Qualified Health, one of the organizations featured on Anthropic's healthcare page for Claude.